Unused fallback models do not guarantee that a streamed Claude request recovers from a refusal. When a stream stops on a refusal with models still left in the list, there are two remedies: send the request again with streaming turned off, or deal with the refusal in application code. The reason is that Claude Platform's beta client-side fallback middleware cannot continue a stream without a credit token, which certain refusals lack. Which refusals are affected depends on the SDK in use.